If the community agreed that grouping has no place in the Model Context Protocol's scope, one retirement criterion of the Progressive Disclosure Working Group would be met. The others are insufficient participation to keep momentum, and a resolved problem space, meaning that conventions are established or other working groups have absorbed the topic. The lifecycle status that the group holds is called Active Exploration.